**`BetaAnalyticsSpeed`, `BetaAnalyticsUsageCostInferenceGeo` and `BetaAnalyticsUsageCostSortOrder`**

`BetaAnalyticsSpeed`, `BetaAnalyticsUsageCostInferenceGeo` and `BetaAnalyticsUsageCostSortOrder` are three types in the Claude platform's beta organization Analytics API, and each has two string values. The speed type is `"fast"` or `"standard"`, the inference geo type is `"global"` or `"us"`, and the sort order type is `"asc"` or `"desc"`.

```
BetaAnalyticsSpeed = "fast" or "standard"
BetaAnalyticsUsageCostInferenceGeo = "global" or "us"
BetaAnalyticsUsageCostSortOrder = "asc" or "desc"
```